Certified queries and live sharing, two features of Claude Data, are generally available, according to an entry in Anthropic's Claude changelog. The entry announced that both had moved out of beta. Certified queries are official queries that an organization's data team has approved for reuse in new dashboards. Live sharing lets colleagues who open a shared dashboard see results from the sharer's connections. The changelog files the announcement under the Artifacts feature and lists it for Team and Enterprise accounts.